A research assistant, Leila, transcribes her lab's weekly Zoom seminars with a bot. After she moves it into a container on a server, the bot signs up for the meeting's sound without any error, yet no sound ever arrives.

The Zoom plugin's Linux transcription bot guide (partner-built/zoom-plugin in anthropics/knowledge-work-plugins) sets up headless audio with a small configuration file. Its Dockerfile creates `~/.config/zoomus.conf` containing a `[General]` section with the setting `system.audio.type=default`.

```dockerfile
# Setup PulseAudio for headless audio
RUN mkdir -p ~/.config && \
    echo "[General]\nsystem.audio.type=default" > ~/.config/zoomus.conf
```

The command makes the `~/.config` directory first and then writes the file. The guide lists creating this same file as the solution to the issue it calls "No Audio in Docker", where the audio subscription succeeds but no audio callbacks follow, which is the symptom Leila sees.